**Q: For our TypeScript Lambda, auth has to be IAM credentials, no tokens. Which client do I build to call Claude on `bedrock-mantle`?**

Build `AnthropicBedrockMantle` from `@anthropic-ai/bedrock-sdk`. Requests made with AWS access keys are signed with SigV4 (AWS's request-signing scheme), and for Claude in Amazon Bedrock on the `bedrock-mantle` endpoint, the SDK signs with SigV4 only through its dedicated Bedrock Mantle client. The Python SDK uses the same class name, imported from `anthropic`.

```typescript
import { AnthropicBedrockMantle } from "@anthropic-ai/bedrock-sdk";

const client = new AnthropicBedrockMantle({
  awsRegion: "us-east-1"
});
```

The standard `Anthropic` client can be aimed at the Bedrock URL too, but that route supports bearer-token authentication only, so it won't meet a no-tokens requirement.